Finding a product and managing a cart are the first stages of a purchase, and Razorpay's Claude marketplace listing assigns named tools to each. For finding products there are two, `search_products` and `get_product_details`. For the cart there are five: `add_to_cart`, `update_cart_item`, `remove_from_cart`, `view_cart` and `clear_cart`. These discovery and cart tools are part of Shop by Razorpay, which covers shopping with merchants in India.